Starting from a blank page does not appeal to Kwame, an electrician new to rule-based trading on Hyperliquid. He would prefer to begin with something already made, show a result to his brother, and later check on whatever he runs.

Keel, a Claude marketplace plugin for building and backtesting strategies for Hyperliquid crypto perpetual futures (perps), lists features for each wish. A user can start from a verified strategy in the Keel library, share a result by link, and see how the strategies they run in Keel are doing. Its tool list includes three library tools and three others:

```
keel_library_list
keel_library_get
keel_library_fork
keel_live_monitor
keel_share_create
keel_open_in_app
```

One limit applies to Kwame's last step. Claude can't move money, place orders, or run a strategy with real capital, so he starts and stops strategies himself in the Keel web app.